A checkpoint file handed to Anthropic's verifier for the beta Access Transparency transparency log can itself cause a verification failure, reported as exit status `1`. One trigger is an origin line that does not match your organization's log, and it applies to files given by `--from` and by `--from-trusted` alike. The other trigger is a signature that the release's built-in ECDSA key does not verify, which `axt-verify` fails for files supplied through `--from`.